A build engineer lists the libraries her demo uses before submitting it to anthropics/claude-code-playground, Anthropic's GitHub repository. Most are MIT or Apache-2.0, one is GPL, and another has terms she cannot identify. She also wonders whether tools needed only at build time belong on the list.

The pre-flight checklist, `_template/PREFLIGHT.md`, answers each point. The Dependencies table in the entry's README must be filled in for every runtime and build dependency, or say "None". Every license in it should be permissive: MIT, Apache-2.0, BSD, ISC or similar. Anything else, meaning GPL, AGPL, non-commercial, custom terms or unclear, must be flagged in the pull request for review.

Following `_template/README.md`, she writes one row per dependency, build tools included, with the license's SPDX identifier, such as `BSD-3-Clause`. She flags the GPL library and the unclear one in her pull request.